**Q: One bad reference in my model seems to have spread to other tabs. Can Claude show me how far the damage goes, or do I have to hunt sheet by sheet?**

Claude for Excel does the hunting. It catches broken references and traces where they cascade, so you see every affected cell at once. Because a single broken reference can spread across several sheets, this lets you understand the scope before you fix anything.

It can also surface problems you haven't noticed. In Claude Academy's HR headcount planning tutorial, the user only asked for a walkthrough of the workbook. Claude flagged #REF! errors (Excel's marker for a broken cell reference) that the user hadn't asked about and mapped every cell they affected across three sheets. Claude for Excel is available on all paid plans.